For a board-game rules assistant, a developer wants to keep the agent's whole configuration in a YAML document and later pull a few values out of the reply. She knows how to feed YAML to the terminal tool. She doesn't know which fields that endpoint accepts or how its reply is shaped.

Those details belong to the endpoint, and the Claude API reference is where they are documented: endpoint-specific parameters, request fields and response schemas. The `ant` CLI provides mechanics that are common to all endpoints, such as flags, stdin documents and `--transform`, which filters a response with a GJSON path.

```bash
ant beta:agents create --transform id --raw-output <<'YAML'
name: Rules Helper
model: claude-opus-5-6
YAML
```

To extend this beta agents command, she checks the request fields before adding YAML keys and the response schema before choosing another path.